The founder of a small tutoring app sees her Claude API bill climbing and does not know which change would lower it. Claude Code 2.1.247 added a command for an existing project like hers:

```
/claude-api cost-optimize
```

It profiles the project's Claude API spend and then works through cost levers: caching, token hygiene, batch, effort and model choice. It takes one measured change at a time, so she sees a measurement for each step instead of a bundle of edits.

That release also updated the `/claude-api` skill with Admin API coverage, which helps when she manages her organization in code. The coverage includes organization members, invites, workspaces, API keys, rate limit reports, workload identity federation and CMEK.